How much did a second, doubting review actually change? A quality assurance analyst writing up review practices wanted a real number for that question. The audit notes from the toml 0.10.2 run in Anthropic's code-migration-kit-with-claude-code repository give one. During that Python-to-TypeScript migration, an inventory listed rows about specific spots in the Python source, and "skeptic round 1" checked them. The result was recorded as "20/20 rows CONFIRMED, 0 refuted." Corrections were still applied, and the notes say they went "to evidence quality, not types". In practice the fixes included line citations that were off by one, a mislabeled call, a false claim that the two languages misbehave identically, and a reference to a rulebook row that did not exist. The analyst can report that all 20 rows survived while their supporting evidence was repaired.